**A check button next to a key**

Hannah runs a Rust admin dashboard that shows the external keys of her Claude Platform organization. A colleague asked for a "check this one" button, and her stopgap simply fetched the key's record again and showed a green tick when the request went through. The Anthropic Rust SDK has a dedicated beta method for validating an external key: `client.beta().organization().external_keys().validate(ExternalKeyValidateParams)`.

The method sends `POST /v1/organizations/external_keys/{external_key_id}/validate`, where `{external_key_id}` identifies the key. It is a POST request, unlike the GET behind her earlier lookup. Awaiting it returns `ExternalKeyValidateResponse` and not `BetaExternalKey`, the type that represents a key record, so the button needs code written for that response type.

```rust
// params is an ExternalKeyValidateParams;
// awaiting yields ExternalKeyValidateResponse
client.beta().organization().external_keys().validate(params).await
```